The stream idle timeout in the Anthropic Go SDK, set with `option.WithStreamIdleTimeout()`, is the time that a started stream may go without receiving data before it fails. Its default is 5 minutes. The option can be given to the client or to an individual request, and a value of `0` means that there is no limit. This client has the limit turned off:

```go
client := anthropic.NewClient(
	option.WithStreamIdleTimeout(0), // 0 = no limit; default is 5 minutes
)
```